Three fixed statements stand in for a verdict on whether a proposed trademark is likely to be confused with another. A mixed picture reads "Factors cut both ways; attorney judgment required." A search with hits reads "Similar marks found; attorney confusion assessment required before adoption." An empty result reads "No similar marks found in the databases searched; full clearance required before adoption." The memo of the clearance skill in Anthropic's ip-legal plugin (claude-for-legal GitHub repository) picks one of these, because the skill itself reaches no conclusion on confusion.